Priya runs a small interior design studio and already talks to Claude about client proposals. She keeps switching windows to check her mail, look at her schedule and find a supplier's phone number, and she wonders whether Claude could reach those things directly.

The Claude marketplace lists a plugin for this called Airmail. Its description reads: "Manage emails, calendars, contacts, and more from Claude using Airmail's MCP server." The MCP server is the component that gives Claude a set of named tools, such as `list_events` or `move_messages`, which act on the Airmail email client for macOS.

If Priya uses Airmail on her Mac, she opens the Airmail listing at claude.com/marketplace/plugins/airmail and selects "Add to Claude". Email, calendars and contacts then become things she manages from Claude.